Upgrading a workload can remove the option of answering without reasoning. Consider Messages API code that turns off thinking today, for instance on Claude Sonnet 5.5 with `"between_tools"`, and is about to switch to a model whose thinking is always on. The recommended starting point on the new model is an effort level of `low`. That guidance applies to Claude Sonnet 5.6, which always thinks.